A business development manager chose the fast setup so he could triage NDAs before pinging legal. A week later one output feels off, and he wonders which settings he chose himself and how to fix just one part.

On the quick start path, the cold-start-interview skill of the commercial-legal plugin (Anthropic's claude-for-legal repository) asks only Part 0, covering role, practice setting and integrations, plus the playbook side, sales or purchasing. Everything else in the config is written with `[DEFAULT]` markers. The skill's closing message says that when an output feels off, the cause is usually a default that should be tuned, and that the skill producing it will say which.

He has two ways forward. The first command runs the whole interview, and the second redoes one part:

```
/commercial-legal:cold-start-interview --full
/commercial-legal:cold-start-interview --redo <section>
```